**Q: I'm new to the Zoom plugin for Claude. Does it keep a list of places where the React Native Video SDK docs are unreliable?**

Yes. The partner-built Zoom plugin in the anthropics/knowledge-work-plugins GitHub repository has a React Native Video SDK troubleshooting page titled "Deprecated and Contradictions." It lists six known inconsistencies and risks and pairs each with a recommended action. The six are naming inconsistency in examples, README duplication and quality issues, a deprecated annotation helper surface, "not supported" notes in the share docs, API surface drift, and a constraint on verifying the external quickstart. The page says these items were observed from crawled docs and reference pages and from local package analysis.